**How do I get from a quoted excerpt to the full conversation?**

*I'm reviewing a risk detection finding for an agent on self-hosted Claude Managed Agents. Before I change anything, I'd like to know what the agent did before and after the quoted lines, since the excerpt alone doesn't tell me how it got there.*

The link is inside the excerpt. With the finding expanded, look at the evidence under **From the transcript**, open one of the excerpts, and click **Open session**. That lets you read the entire session the finding came from, including everything that surrounds the quoted portion.